**`@beta_tool`, `betaZodTool()` and `betaTool()`: enabling eager input streaming**

`eager_input_streaming` is the per-tool Claude API setting that streams a tool's input as it is generated, without server-side buffering. The Tool Runner (beta) helpers in the Claude SDKs can set it. In Python, the decorator passes it through:

```python
@beta_tool(eager_input_streaming=True)
```

In TypeScript, `betaZodTool()` and `betaTool()` accept it as an option from `@anthropic-ai/sdk` 0.136.0 onward. Earlier versions need the field added by spreading the tool object:

```typescript
const tool = { ...betaZodTool({...}), eager_input_streaming: true }
```